The Questrade MCP server, according to its listing in the Claude marketplace, gives Claude a natural-language interface to a user's Questrade brokerage account. The listing describes three uses of that interface, all carried out through conversation: reading the user's portfolio, getting live market data, and discussing potential trades.